An office manager has rewritten her instructions for submitting expense reports again and again, and the agent still misreads a step. Doing the task herself is easy, but describing it in words is not.

Anthropic's May 13, 2026 guide to computer and browser use with Claude offers an alternative to iterating on text prompts, summed up as "show, don't tell." A person performs the task while the system records screenshots, actions, and optionally voice narration at each step. That demonstration is then replayed as context when Claude executes the same workflow, so the recording becomes a reusable specification.

Anthropic uses this pattern internally in Claude in Chrome, where it is called "Teach Mode," and shared it because the approach is broadly useful for anyone building computer use or browser use products. The guide's recommendations cover Opus 4.6, Sonnet 4.6, Haiku 4.5 and Opus 4.7.